A backend developer's staging agent asked for access to a GraphQL endpoint and got neither a yes nor a no. The request is waiting for her.

The openshell-policy quickstart (anthropics/claude-quickstarts) checks proposed network rules with NVIDIA OpenShell's prover against a ceiling, the signed maximum access. With OpenShell 0.1.2, its `agentpolicy` tool leaves several rule shapes for a person.

Rules on query parameters and GraphQL, MCP or JSON-RPC options come back `unsupported` or are not translated. Rules with `enforcement: audit`, no enforcement, or `tls: skip` come back `unsupported`. The prover passes `allowed_ips`, yet `agentpolicy` still hands it to a person. A path with a wildcard in the middle, such as `/repos/*/x/**` against a wildcard ceiling, may time out; `agentpolicy` tries again first. `credential_binding` is not checked and not used.